Priya runs a one-person bakery and pays for a Claude Max plan. She wants to build a small tool that turns emailed cake orders into a tidy prep list, but she has held back because she assumes that calling Claude from her own code means entering a card in a second billing system.

Her plan already includes monthly credits for the Claude API. Claude Max, Ultra, and Team plans all come with them, and discounted Team plans do too. The credits are meant for building and running your own applications and agents, which describes her order tool.

To receive them, Priya links a Claude Console organization (her account at platform.claude.com) to her Max plan, and credits are then delivered to that organization. Claude Platform requires no payment method for this, so she can start without adding a card there.